**`ANALYST_ENV_ID`, `ANALYST_AGENT_ID` and `ANALYST_AGENT_VERSION`**

These three `.env` keys come from the Claude Cookbook data analyst example for Claude Managed Agents. They hold `env.id`, `agent.id` and `str(agent.version)`, written with `set_key` from python-dotenv, so another notebook can start sessions with the same environment (container template) and agent (model, prompt and tools). Warning: add `.env` to `.gitignore` before running this Python code, and never commit the file.

```python
from dotenv import set_key

set_key(".env", "ANALYST_ENV_ID", env.id)
set_key(".env", "ANALYST_AGENT_ID", agent.id)
set_key(".env", "ANALYST_AGENT_VERSION", str(agent.version))
```